Lena, a freelance developer, submitted a client's bookkeeping plugin to Anthropic's directory on Monday. The client wants a go-live date for a newsletter and keeps asking how many days the check takes.

Lena can't quote a number, because review time for a directory submission isn't fixed. Anthropic checks each submission before listing it, without a set duration for that review. What she can report is where things stand. The developer portal at claude.ai/directory/manage shows the submission's current state, and the guide "Track your directory submission" explains what each status means and who acts next. Opening the portal tells her whether the next move is hers or Anthropic's, and she can suggest that the client schedule the newsletter after the listing is live.